Claude Models on Google Cloud (Google managed) offers PDF support, Claude's analysis of text and visuals in PDF files, for all models through the Messages API. Amazon Bedrock (bedrock-runtime) has the same terms. Both accept base64 sources only, which means the encoded PDF is included in the request, and a `file_id` reference to a Files API upload is not an option. Managed Agents is not listed for PDF support on either platform.